**Awkward pauses in a mock interview**

An interview-practice app plays the hiring manager with Claude Opus 5.6 on Google Cloud. Testers like the follow-up questions but say the replies come too slowly to feel like conversation. The developer would rather pay more than change models.

Fast mode offers that trade: faster output at premium pricing. On December 21, 2026, it launched for Claude Opus 5.6 (`claude-opus-5-6`) on both Google Cloud offerings, Claude Models on Google Cloud (Anthropic managed) and Claude Models on Google Cloud (Google managed). The setting is the same on each:

```json
"speed": "fast"
```

On the Google managed offering, the parameter goes on a Messages API request, and Google Cloud sets the prices. A developer on that offering should take the cost estimate from Google Cloud's prices.